A reporting developer has forty heavy CRM queries, each taking about half a minute. To finish before the morning meeting, he considers firing all of them at the same moment.

Salesforce caps this. The salesforce-api skill reference in Anthropic's claude-tag-plugins repository lists a hard limit of 25 concurrent long-running requests, where long-running means 20 seconds or more. His half-minute queries meet that definition, and forty at once exceeds 25, so he has to stagger them and keep no more than 25 in flight.

The same reference shows a way to investigate why a query is slow. The query plan reports index usage, cost and cardinality for a statement in SOQL, Salesforce's query language:

```
GET /services/data/v66.0/query?explain=<soql>
```

For exports of tens of thousands to millions of rows, it describes Bulk API 2.0, which runs asynchronously through `POST /jobs/query`.